**We have 300 people and most don't have GitHub accounts. I assume each of them needs read access to the plugin repo before our synced plugins work on claude.ai?**

No, none of them do. With organization sync, the claude.ai feature that distributes plugins from a marketplace repository (the Git repository listing your plugins), members need no access to that repository, and their personal Git credentials play no part.

The reading is done on the organization's side. Sync fetches the repository's default branch using the GitHub or GitLab connection that your organization has set up on claude.ai, picking the one that matches the repository's host. That connection is what needs access, so you can leave the repository's member list as it is.